A user's to-dos, promises, people and way of writing are the four subjects named in one Claude marketplace listing, in the words "your to-dos, promises, people and how you write." Skills bundled with the plugin say both when the user's Machine should be used and how to use it. The plugin that carries these skills is The Machine, which links Claude to that user's own Machine.